**Troubleshooting: a Claude prompt worked in testing but fails with real users**

**Symptom.** A prompt for Claude seemed to work perfectly during development. After release, it fails on requests from real users.

**Likely cause.** The prompt was tried once or a couple of times with the developer's own inputs and judged good enough. Engineers commonly fall into this trap. No developer can predict all the ways users will interact with a prompt, so something that holds up in limited testing might fail completely under real-world usage patterns.

**A fix that only partly helps.** Rerunning the prompt a few times by hand and adjusting it for one or two corner cases is an improvement over a single test. It does not close the gap, since users will often do very unexpected things that the developer never considered.

**The fix that addresses the cause.** Move from manual checks to prompt evaluation, which is automated testing that gives objective metrics on whether a prompt is effective.

1. Run the prompt through an evaluation pipeline. The pipeline produces measurable scores showing how well the prompt handles a variety of inputs, which replaces gut feeling and limited manual testing.
2. Change the prompt.
3. Run the changed prompt through the pipeline. The new scores show immediately whether the change improved or hurt performance.
4. Continue iterating on the basis of the scores.

With scores in hand, the developer knows whether a fix worked instead of guessing, and can make further changes to the prompt with confidence.